`"default"` is the Claude API's name for one form of server-side refusal fallback, and the Anthropic C# SDK writes it as `Fallbacks = new Default()` on the beta messages call. The outcome turns on the refusal's category. If the category has a recommended fallback, that model re-serves the request within the same call. For every other category the refusal stands. The form needs the beta `server-side-fallback-2026-07-01` and is documented only for the Claude API and Claude Models on Google Cloud (Anthropic managed).

```csharp
Fallbacks = new Default(),
Betas = ["server-side-fallback-2026-07-01"],
```